**Why `gh pr` is rejected while `gh workflow list` works**

The dividing line for GitHub commands in a Claude Code cloud session is GraphQL versus REST. Subcommands that use GraphQL, including `gh pr` and `gh issue`, are turned away by the GitHub proxy, while REST-based ones like `gh workflow list` go through. If the built-in GitHub tools lack an operation you need, Claude can reach the REST API through `gh api`. No `gh auth login` step comes first, since the pre-installed `gh` CLI picks up `GH_TOKEN` on its own.